A developer on Model Context Protocol (MCP) version 2026-07-28 cannot take an unused number such as `-32050` for a custom error, nor repurpose `-32021` to mean something else. Both are prohibited, because only the MCP specification defines codes from `-32020` through `-32099`, and defined codes keep their specified meanings. In this version, `-32022` is `UnsupportedProtocolVersion`, `-32021` is `MissingRequiredClientCapability`, and `-32020` is `HeaderMismatch`.